**Questions and answers on reviewing an Anthropic service account in Terraform**

These answers concern `anthropic_service_account`, the resource for named non-human identities in the Anthropic Terraform provider (`anthropics/anthropic`).

*Where is a service account's authorization defined?*
It lives on whatever references the account, namely federation rules. The service account itself is a pure identity, a name plus an organization.

*Which org-level role does it have?*
The optional String argument `organization_role` sets the role and accepts "admin" or "developer". Its default is `developer`. A missing line doesn't prove that the default applies, because removing the argument from the configuration keeps the current value.

*What does the resource report that cannot be configured?*
Its read-only attributes are `id`, `created_at`, `updated_at`, `archived_at`, `created_by_actor_id`, `updated_by_actor_id` and `archived_by_actor_id`. The `id` attribute holds the service account's tagged ID.

*How can a reviewer tell that an account is archived?*
If `archived_at` is set, the service account is archived.

*Who created, changed or archived it?*
The three attributes ending in `_by_actor_id` answer this. Each contains the tagged ID of an actor, with the prefix `user_` or `svac_`. They cover creation, the most recent update and archiving.

*Can an account that already exists be brought under Terraform?*
Yes. Import works by the account's ID, for example with the `terraform import` command:

```shell
terraform import anthropic_service_account.example_service_account '<service_account_id>'
```